**Is the earnings command in anthropics/financial-services basically a four-stage process?**

Yes. The earnings command in the equity-research plugin of Anthropic's anthropics/financial-services repository lays out its workflow in four steps. Step 1, "Gather Information," identifies the company and the quarter. Step 2, "Verify Timeliness," checks that the earnings data is current before any work proceeds. Step 3, "Load Earnings Analysis Skill," uses the `earnings-analysis` skill to build the report. Step 4, "Deliver Output," hands over a DOCX earnings update of 8-12 pages along with a short summary. The timeliness check comes before the analysis, so stale data is meant to be caught before the report is written.